**`HTTP_PROXY` is left unset in an MCP tunnel stack**

`HTTP_PROXY` should not be defined for a Claude Enterprise MCP tunnel stack that sits behind a forward proxy. The setup component and the tunnel client learn the forward proxy's address from `HTTPS_PROXY`, whose value has to begin with `http://`, as in `http://proxy.example.corp:3128`. `NO_PROXY` can be omitted, since connections to Anthropic are the sole users of the forward proxy. For a forward proxy that asks for credentials, the preferred arrangement is a rule that lets the stack pass without any.